**Q: Our Claude Code workflow scripts build their `agent()` prompts at runtime, and we're on Vertex. Does the safety classifier treat those prompts as if a user typed them?**

Not since Claude Code 2.1.277 (September 18, 2026). That release changed how a workflow script's computed `agent()` prompts reach the subagent, the agent that receives the prompt. They arrive framed as script-authored text, so the safety classifier does not read them as coming from the user.

The change applied to Bedrock, Vertex and Foundry, so your Vertex sessions are covered once they run 2.1.277 or later. Use `claude --version` to check the version on the machines that run the workflows.